**Won't the Etherscan connector just hand back rounded amounts and shortened addresses? I want to be able to double-check what I get.**

Its listing says otherwise. According to the Claude marketplace listing for the Etherscan connector, results preserve exact addresses, hashes, amounts and timestamps, and the stated purpose is that you can verify them on Etherscan. If a lookup returns a transaction hash or a transfer amount, you can take that exact value to the Etherscan block explorer and compare it with the public record there. This is the listing's description of the connector's results, and checking them on Etherscan is the way it offers to confirm them.